A release manager at a robotics firm checks that each model file is genuine on the day it goes live. A teammate asks what would happen if someone altered the file a month afterward, and she realizes her process would not look again.

Anthropic's "Zero Trust for AI Agents" guide flags this gap in its advice on cryptographic signing. Signatures verified only at deployment, it warns, might not catch subsequent tampering.

The guide recommends two practices. Models and software should be signed at every stage through production deployment, and integrity should also be verified at runtime, since runtime verification confirms ongoing integrity. Both serve the goal the guide sets for supply chain work, which is that component integrity be verified and validated as tamper-free. The release manager would extend signing across her whole pipeline and add checks on the running system.